A freight logistics platform asks for proof of each Anthropic access event the moment it lands on the Compliance API Activity Feed. The freshest events sometimes come back with `404`, and the pipeline marks them as failed.

The request is simply early. In the Access Transparency transparency log (beta), an inclusion proof from `GET /inclusion` shows that one event sits at its position under a checkpoint, the signed statement that commits to the log's contents. Anthropic publishes a new checkpoint whenever the log grows. A newly served event's proof becomes available once a checkpoint covering its position is published, which normally happens very shortly after the event appears.

Asking before then returns `404`. The pipeline should wait a short time and retry the inclusion request before treating a just-served event as a problem.